**Same scope, whichever way a file is named**

Only files staged for the current task should be reachable through an upload in Claude's browser use tool (`browser_toolset_20260801`), however they are identified. Where the executor can read the application's files directly, a `file_upload` call can give filesystem locations such as `["/home/user/uploads/summary.pdf"]` in `paths`. Where it can't, the application stages the files and issues identifiers with a meaning of its own choosing. Those go in `document_ids`, alone or together with `paths`.